Before each term, a teacher uploads a workbook to a class site that shows pictures rather than PDFs. He needs every page as its own numbered JPEG and does not want to export them one by one.

With pypdfium2, the Python binding for Chromium's PDFium library, a loaded `PdfDocument` can be iterated directly, so one loop reaches every page. The PDF skill reference in Anthropic's anthropics/skills repository uses this pattern:

```python
import pypdfium2 as pdfium

pdf = pdfium.PdfDocument("document.pdf")
for i, page in enumerate(pdf):
    bitmap = page.render(scale=1.5)
    img = bitmap.to_pil()
    img.save(f"page_{i+1}.jpg", "JPEG", quality=90)
```

Each page is rendered at `scale=1.5`, converted to a PIL image with `to_pil()` and saved as a JPEG with `quality=90`. Because the file name uses `i+1`, the first page becomes `page_1.jpg`, the second `page_2.jpg`, and so on.